**Clearing content from history takes a second step**

Removing an entry from a Claude Managed Agents memory store (beta) and erasing its text from the store's history are different actions. The Python SDK call `client.beta.memory_stores.memories.delete(mem.id, memory_store_id=store.id)` performs only the first, since the `memver_...` snapshots of earlier changes survive the deletion. For sensitive content, the follow-up is to redact the memory versions that contain it, where `version_id` identifies one of them:

```python
client.beta.memory_stores.memory_versions.redact(
    version_id,
    memory_store_id=store.id,
)
```

A version that is the current head of a live memory can't be redacted until a newer version is written or the memory is deleted.